Journal-source breakdown, vendor mix, headcount delta and volume × rate are all views of the activity sitting behind a P&L or balance-sheet line, and they can show why that line moved. Claude is instructed to examine such activity via the internal-gl MCP when working out a driver, the sentence explaining a variance. The instruction appears in variance-commentary, a skill of the month-end-closer plugin in Anthropic's GitHub repository anthropics/financial-services.